When a running background agent in Claude Code is busy with a command and a message is sent to it, the command keeps going: it shifts to the background without being halted, and the message reaches the agent sooner. This was a change to SendMessage that shipped in version 2.1.317 on November 3, 2026.